**Identifier fields on `ccr_agent_proxy_anthropic_oidc_token_exchanged`**

In Anthropic's Compliance API, a `ccr_agent_proxy_anthropic_oidc_token_exchanged` activity records the Claude Code agent proxy exchanging an identity token for cloud credentials. These fields identify the exchange:

- `credential_id`: the credential row the exchange ran for, e.g. "apc_01HX...".
- `profile_id`: the agent proxy profile the credential belongs to, e.g. "capp_01HX...".
- `session_id`: the triggering Claude Code session, as "cse_01HX..." or "session_01HX...", whichever form the session's credential presented.
- `target`: the configured target, e.g. "aws" or "gcp".
- `agent_id`: the owning agent, e.g. "cagt_01HX...", empty when no agent owns the session.